For one agent among several to log in to an MCP server with a user's stored token, that agent's own definition has to declare the matching server. The token itself needs no per-thread setup in Claude Managed Agents (beta), because the vaults named once in `vault_ids`, when the session is created, apply to every thread. This is how vault credentials behave in a multiagent session.